The head of a research team is asked by her analysts to consider a new way of getting economic data into Claude. Before the meeting, she wants a short note on how the offering describes itself, in its own words, so that the team can separate the pitch from its own evaluation.

The offering is Macrobond Assist, listed in the Claude plugin marketplace. Its tagline reads "Spend your time on the analysis, not on finding the data". Further down, the listing makes three brief statements about the product: "Private by design.", "Grounded in trusted macro intelligence." and "Ready for institutional AI deployments."

All four lines are the Macrobond Assist listing's own description of the product, so she records them in her note as quotations attributed to the listing. She places them next to the listing's headline figure of 290M+ licensed macroeconomic time series that the plugin connects to Claude.